**A teammate insists that moderating a billion posts a month with any Claude model runs to six figures. I want to push back. Is he right?**

Not for every model. Anthropic estimates $3,610 USD per month for Claude Haiku 5.5 on a social media platform with 1 billion posts of 100 characters each. You can show him the arithmetic (MTok means one million tokens):

- Input: 28,600 MTok × $0.10/MTok = $2,860
- Output: 1,500 MTok × $0.50/MTok = $750
- Total: $2,860 + $750 = $3,610

He may be thinking of Claude Opus 5 or Claude Opus 4.8, each estimated at $180,500 USD for that workload. The output figure assumes 3% of posts are flagged at 50 tokens each, and actual costs might differ from the estimate.